**What an MCP tool must return to pass a blocking hook in Claude Code**

An MCP tool used as a Claude Code hook can run without error and still cause a block. On events like `UserPromptSubmit` and `PreToolUse`, a hook configured to block on failure accepts only an empty answer, `{}`, or JSON that sets some hook output field besides `reason`; any other non-empty answer is a failure. A disconnected server or an error returned by the tool is also a failure. These rules apply to `mcp_tool` hooks with `"onFailure": "block"`, which requires Claude Code v2.1.328 or later.